When an entire hosting platform region goes down during an Agent Battle session, the event can move to a new address. Participants switch over with `git pull && ./setup.sh --restart` once the host has put a fresh `EVENT_URL` into `.env.event` and pushed it. That new URL is a quick tunnel, and the HOST.md runbook reserves this route as a last resort. To obtain it, the host clones the workshop repo on any machine and runs:

```bash
./host.sh
```